**Keeping local paths out of what Claude reads**

A local path can reach Claude by several routes in the browser toolset (beta, Anthropic Python and TypeScript SDKs), since the SDK doesn't mask it. The routes include error text from a driver member, a dismissed dialog's message, the error of a failed download, and the line that `left_click` or a similar action returns. Refusals from a URL policy, file policy or `confirm` callable are passed along verbatim too. Control the wording yourself: catch exceptions in your members and replace them with a path-free message in a `ToolError`.